Because reading and replacing an IP allowlist through the Claude Admin API is a beta capability, a hand-written HTTP request needs two headers every time, for reads as well as writes. One is `anthropic-version`. The other is the beta header, which the SDK and the `ant` CLI attach automatically but a raw request must state itself: `anthropic-beta: admin-ip-allowlist-2026-10-22`.